**Stopping the duplicate message**

Aisha runs the IT help desk at a publishing house. Her team already posts a chat message to each employee whose ask for more Claude spending room is granted. Employees have started reporting that an email about the same approval arrives too.

That email comes from Anthropic. When a request is approved through the Claude API's beta Approve Spend Limit Increase Request endpoint (`POST /v1/organizations/spend_limit_increase_requests/{spend_limit_increase_request_id}/approve`), Anthropic emails the requester unless `suppress_notification` is set. This is an optional boolean body parameter. Aisha adds it so her chat message is the only notice:

```json
{
  "amount": "50000",
  "suppress_notification": true
}
```

For approvals where she wants Anthropic's email to go out, she leaves the parameter off.